**Q: My understanding is that claude-for-manufacturing checks whether we can actually build a part before it suggests bidding, not after. Is that right?**

Yes, and the order is deliberate. In the RFQ-to-quote chain of the claude-for-manufacturing plugin, the manufacturability check runs before the bid recommendation, so a job that cannot be built as specified is caught at intake rather than after someone has priced it.

The intake form contract, which defines what `customer-inquiry-intake` hands to `quote-build`, preserves that ordering by carrying `constraint_violations` alongside the recommendation it informed. In the contract's worked example, one entry of the reasoning points straight at the violation:

```yaml
recommendation: bid
recommendation_reasoning:
  - "One tolerance is below demonstrated capability on this process; see constraint_violations."
```